Gustav got pulled onto a product launch and vanished from his Model Context Protocol (MCP) Working Group for four months. He also changed employers along the way. Back at his desk, he finds he is no longer listed as active and wonders whether he has been removed for good.

He has not. Under SEP-2149 (MCP Group Governance and Charter Template, Final, created 2025-01-15), WG Members, the sustained contributors of a specific group, move to emeritus status after 3 consecutive months without participating. They may return by demonstrating renewed participation.

The role carries two ongoing responsibilities: continuing to contribute in good faith, and keeping one's name, organization and Discord name in the group's member list. Gustav's route back is to start taking part in the group's work again, and to correct his organization in the member list so it shows his new employer.